`creator_subject` and `creator_issuer` are two sources for values in `inference.headers`, the request headers that a self-hosted Claude Managed Agents server adds to model calls. `creator_subject` supplies the single sign-on subject of the session's creator, or `server` for the server API key. `creator_issuer` supplies the `issuer_url` of the creator's identity provider, or `cma` for the server API key. The header names in these entries are examples:

```yaml
x-creator: { from: creator_subject }
x-creator-issuer: { from: creator_issuer }
```